A second-year student who used to write software wants to find where her study schedule is saved on disk and see what it records.

The study-plan skill of the Law Student plugin in Anthropic's claude-for-legal repository writes its plan to `~/.claude/plugins/config/claude-for-legal/law-student/study-plan.yaml`. The skill's template opens with these example values:

```yaml
plan_type: bar  # or law-school-exam or semester
exam_date: 2026-07-28
jurisdiction: CA
exam_format: state-specific  # or NextGen / UBE
created: 2026-05-08
last_updated: 2026-05-08
weeks_to_exam: 12
hours_per_week: 25
days_per_week: 6
mode: normal  # or cram
```

So `plan_type` can be bar, law-school-exam or semester, `exam_format` can be state-specific, NextGen or UBE, and `mode` can be normal or cram. Four more fields follow: `phases`, `subjects`, `schedule` and `session_history`. If the file already exists, the skill says to extend it rather than overwrite it.